**We're on a Claude Team plan. I believe an admin can switch off what installed artifact apps are allowed to do on people's computers, is that correct?**

Yes. Admins on Team and Enterprise plans can turn app permissions and full access on or off for their organization. These settings apply to desktop apps made with Claude's "Install as app" beta, announced November 24, 2026. App permissions cover common features that Claude can tightly control, while full access lets an app ask to run programs and read, change, or delete files. Individual users choose permissions for each app separately. Among the things an installed app can do are sending notifications and adding items to the menu bar or system tray.